**The connection in Linked billing**

A connection is the link between a customer's Claude organization and one of the developer's user profiles, the records that represent customers in the developer's own organization. It is created when the customer approves the developer's OAuth app, and a single approval is enough. With the connection in place, the developer's back end authenticates as its own operator service account and names the customer's user profile on Claude API requests in order to bill that customer. Linked billing is in beta on the Claude API.